`pagingEachItem()` is the Claude PHP SDK method that turns a Managed Agents event listing into something a `foreach` can walk event by event. Chained onto `$client->beta->sessions->events->list($session->id)`, it provides the polling alternative to streaming a session. Every event it yields exposes `$event->type` and `$event->id`, which is enough to print a simple log of the session.

```php
foreach ($client->beta->sessions->events->list($session->id)->pagingEachItem() as $event) {
    echo "{$event->type}: {$event->id}\n";
}
```